You can give a Claude API agent a toolset while leaving its web tools off. Add one entry per unwanted tool, setting `enabled: false` for `web_search` and for `web_fetch`. To equip the same agent with a skill kept in your repository, write the skill directory's relative path under `skills`. In an agent file for `ant apply` (`ant` CLI 1.30.0 or later), the switches go in the `configs` list of `agent_toolset_20260401`:

```yaml
tools:
  - type: agent_toolset_20260401
    configs:
      - {name: web_search, enabled: false}
      - {name: web_fetch, enabled: false}
skills: [../skills/pr-summary]
```